**Finding and editing documents with @claude**

A search across all connected sources, together with reading documents and submitting relevance feedback, is available to @claude (Claude Tag) through the enterprise-search plugin. Individual document services have plugins of their own. Searching, reading, uploading and sharing files, plus folders and Docs/Sheets export, are handled by google-drive. Page search, spaces, comments and reading, creating or updating content are handled by confluence. Search, pages, databases, blocks and block children are handled by notion. The claude-tag-plugins repository from Anthropic includes all four.